The Computer Toolset Quickstart lives in the `computer-toolset` folder of Anthropic's GitHub repository anthropics/claude-quickstarts. It is the minimal VNC example of Claude's computer toolset, `computer_toolset_20260801`, and comes in both Python and TypeScript. A developer declares one toolset entry in `tools`. The model then calls each desktop action, such as `screenshot`, `left_click` or `type`, as its own tool. A driver receives those calls and runs them on a desktop.